**`/fork` and worktrees**

`/fork` forks a Claude Code session. Claude Code 2.1.221, released August 4, 2026, changed where the forked session does its work: it creates a new worktree of its own. Before this release, a session forked with `/fork` worked in the checkout that belonged to the original session.